**I put `client_secret` right beside `client_id` in my vault credential's refresh settings. A teammate says that's the wrong spot for Claude Managed Agents. Who's right?**

Your teammate is. In an `mcp_oauth` credential, which is an OAuth login for an MCP server stored in a Managed Agents vault, the secret goes one level deeper, inside `token_endpoint_auth`, along with `type: "client_secret_post"`. The `refresh` hash has four other keys: `token_endpoint`, `client_id`, `scope` and `refresh_token`. For Slack in the Ruby SDK it looks like this:

```ruby
refresh: {
  token_endpoint: "https://slack.com/api/oauth.v2.access",
  client_id: "1234567890.0987654321",
  scope: "channels:read chat:write",
  refresh_token: "xoxe-1-...",
  token_endpoint_auth: {
    type: "client_secret_post",
    client_secret: "abc123..."
  }
}
```

Nest this whole block in the `auth` hash that you send to the beta method `client.beta.vaults.credentials.create`.